Live artifacts, which are web pages that Claude saves, were added to Code sessions on the user's computer in Claude Desktop v20.10192.0 (2026-12-29) for third-party (3P) deployments. They arrived there even where the organization had turned tasks off. In those sessions Claude could find, change, and make live artifacts. Setting `liveArtifactsEnabled` to `false` turned them off.